# Worked example: turning a Zoom authorization code into stored tokens

Suppose a user has just clicked "Allow" for an app that uses Zoom's User Authorization OAuth. Zoom redirects the browser to the app's callback with a `code` parameter, the authorization code. According to the OAuth flows guide in the partner-built Zoom plugin, found in Anthropic's knowledge-work-plugins repository, that code expires in 5 minutes and should be exchanged immediately.

After verifying the `state` parameter, the guide's Express `/callback` handler runs this block, using `axios` for HTTP and `qs` (the `query-string` package) for form encoding:

```javascript
try {
  const response = await axios.post(
    'https://zoom.us/oauth/token',
    qs.stringify({
      grant_type: 'authorization_code',
      code: code,
      redirect_uri: process.env.ZOOM_REDIRECT_URL
    }),
    {
      headers: {
        'Authorization': `Basic ${Buffer.from(
          `${process.env.ZOOM_CLIENT_ID}:${process.env.ZOOM_CLIENT_SECRET}`
        ).toString('base64')}`,
        'Content-Type': 'application/x-www-form-urlencoded'
      }
    }
  );

  const { access_token, refresh_token } = response.data;

  // Store tokens securely (encrypted) per user
  await saveUserTokens(req.session.userId, {
    access_token,
    refresh_token
  });

  res.send('Authorization successful!');
} catch (error) {
  res.status(500).send('Token exchange failed');
}
```

The request body carries three fields: `grant_type` set to `authorization_code`, the `code` itself, and `redirect_uri`. The app's credentials travel in the `Authorization` header, where the client ID and client secret are joined with a colon, base64-encoded and prefixed with `Basic`. The other header marks the body as `application/x-www-form-urlencoded`.

From Zoom's response the handler pulls two values, `access_token` and `refresh_token`. It passes them to `saveUserTokens` along with `req.session.userId`, and the code comment states that storage should be secure, encrypted and per user. The browser then receives "Authorization successful!". If the exchange throws an error, the handler responds with HTTP 500 and the message "Token exchange failed".